After every visit to a family's home, a caseworker loses most of an afternoon to the write-up, and he wonders how much of that time AI drafting has saved for people in his job. Anthropic's case study on Binti, a child welfare technology company whose AI tools are powered by Claude, gives numbers reported by social workers themselves.

Those using Binti's AI tools reported a 50% reduction in home visit report writing time. In hours, the task went from 3-4 hours to under 2 hours. Some social workers saw larger gains, with time savings as high as 75%. He should read 50% as the reported reduction and 75% as the upper end that only some workers reached. The savings come from a feature that turns recordings of family meetings or handwritten notes into AI-drafted documentation ready for review.